**Which block type holds Claude's note before a tool call**

An agent built on the Claude API may find Claude's brief note ahead of a tool call in either a `text` block or a `thinking` block, depending on the model. The `thinking` form appears on `claude-opus-5-5`, `claude-opus-5-6`, `claude-sonnet-5-5`, `claude-sonnet-5-6`, `claude-fable-5`, `claude-fable-5-1`, `claude-fable-5-2`, `claude-mythos-5-1` and `claude-mythos-5-2`, while all other models use `text`. Notes delivered in `thinking` blocks this way are called progress updates, a beta feature.